Attaching a customer-managed key to a Claude workspace is permanent, and it turns off some features. Before you attach one, check which features are turned off and whether the workspace depends on any of them. This applies when you plan encryption keys as part of setting up Enterprise Frontier Safeguards (EFS), Anthropic's beta Zero Data Retention offering.